The mute buttons in a podcast studio's audio mixer are only a few pixels wide. Claude, driving the mixer through the computer use tool (screenshots, mouse and keyboard), finds the correct track but lands next to the button. The studio captures a 4K monitor and squeezes the picture into a fixed square.

Near misses in the right area have three likely causes: the target is very small, detail vanished when a 4K or larger source was downscaled, or resizing distorted the aspect ratio.

The `computer_toolset_20260801` toolset has a member tool named `zoom` for this. Leave it enabled and implement it in the application, so Claude can inspect a region at full resolution. Then improve the captures themselves: take them at a lower DPI or crop to the relevant region, and preserve the aspect ratio whenever an image is resized.